`claude --continue` resumes the most recent Claude Code session in the current directory. It lets a task stretch across several sittings without you explaining the context again, and Claude Code saves every conversation locally. If the directory has no session yet, the command prints `No conversation found to continue` and exits.

```bash
claude --continue
```